# Onboarding letter: the four branches of our Claude tool loop

Welcome to the team. Our trip planner calls Claude Opus 5.6 through the Claude Messages API, with a `get_weather` client tool (one that our own code runs) and web search, which is a server tool. Most turns go smoothly. The loop has four extra branches for the turns that don't, and you will meet all of them.

The first branch handles truncation. A response that hits the `max_tokens` limit during tool use is cut off, so we send the request again with a higher `max_tokens` value.

The second handles `pause_turn`. The API might return this stop reason when a request uses server tools such as web search. We continue by passing the paused response back in a follow-up request exactly as it came. Please don't tidy or trim it.

The third covers our own tool failing while it runs. When the weather service is down, we tell Claude so in a `user` message, using a `tool_result` block that holds the error text and a flag:

```json
{
  "role": "user",
  "content": [
    {
      "type": "tool_result",
      "tool_use_id": "toolu_01A09q90qw90lq917835lq9",
      "content": "ConnectionError: the weather service API is not available (HTTP 500)",
      "is_error": true
    }
  ]
}
```

The `tool_use_id` is the `id` of the `tool_use` block we are answering.

The fourth covers a call that our validation rejects, for example a `get_weather` call without its required `location`. The reply has the same shape as above: a `tool_result` that states what is wrong, with `"is_error": true`. Claude Opus 5.6 can then attempt the call again with corrections.